# How to open a notification stream with `subscriptions/listen` in MCP 2026-07-28

A Model Context Protocol (MCP) client on specification version 2026-07-28 sends a `subscriptions/listen` request to open a long-lived channel for notifications that arrive outside the context of a specific request.

**1. Supply both params.** The `SubscriptionsListenRequestParams` type has two fields, and both are required. The first, `_meta`, is a `RequestMetaObject`. The second, `notifications`, is a `SubscriptionFilter`, the object that names what the client wants to receive on this stream.

**2. Ask for each notification type you need.** Nothing is delivered by default. Every type is opt-in, and the server MUST NOT send a type that the client did not explicitly request.

**3. List resources by URI.** To learn when particular resources change, put their URIs in the `resourceSubscriptions` string array. The client is then subscribed to `notifications/resources/updated` for those URIs. This array takes the place of the former `resources/subscribe` RPC.

**4. Send the request.** This one listens for changes to the tool list and for updates to one file:

```json
{
  "jsonrpc": "2.0",
  "id": "listen-1",
  "method": "subscriptions/listen",
  "params": {
    "_meta": {
      "io.modelcontextprotocol/protocolVersion": "2026-07-28",
      "io.modelcontextprotocol/clientInfo": {
        "name": "ExampleClient",
        "version": "1.0.0"
      },
      "io.modelcontextprotocol/clientCapabilities": {}
    },
    "notifications": {
      "toolsListChanged": true,
      "resourceSubscriptions": ["file:///project/config.json"]
    }
  }
}
```

Since this filter requests nothing about the prompt list, a conforming server may not send prompt list change notifications on the stream.